Out of habit, a developer on a bakery chain's ordering agent stores credentials in Kubernetes under keys like `token`, `cert` and `key`. She is manually provisioning the Helm chart for MCP tunnels on Claude Platform (research preview), and those keys will not work, because the chart reads specific ones.

Manual provisioning uses two Secrets. Their names are her choice, while the keys inside are fixed: `tunnel-token` in the token Secret, and `tls.crt` plus `tls.key` in the certificate Secret. With the `mcp-tunnel` namespace in place, she creates them:

```bash
kubectl -n mcp-tunnel create secret generic mcp-tunnel-token \
  --from-literal=tunnel-token='eyJ...'
kubectl -n mcp-tunnel create secret generic mcp-tunnel-cert \
  --from-file=tls.crt=data/tls.crt \
  --from-file=tls.key=data/tls.key
```

The token comes from the Claude Console, and the two files are the server certificate and key she generated. In `values.yaml`, `external.tunnelTokenSecretName` and `external.serverCertSecretName` tell the chart which Secret names she picked.